The `cmek_key_disabled` code tells a Claude Messages API caller that the workspace's customer-managed encryption key (CMEK) is disabled. A CMEK is a key that the customer holds in its own key management service. The code arrives with a 400 error, and Messages API requests in any workspace that uses the key return it for as long as the key stays disabled. Disabling can take up to 1 hour to apply, so requests in flight during that hour might still succeed.